Web search, retrieval and tool use can be the fix when a large language model lacks the knowledge a task needs. Such gaps trace back to the knowledge cutoff and to training data that covers some topics far better than others. Recognizing when one of those three fixes applies is a skill, and it is among the learning outcomes of the Claude Academy course "AI capabilities and limitations".